Luis maintains a typed client for a retailer whose Claude agents run on in-house servers. He wrote the function that halts a job to return nothing, on the assumption that a stop request would come back empty.

That assumption discards useful data. The Claude API's beta Stop Work endpoint, `POST /v1/environments/{environment_id}/work/{work_id}/stop`, returns a `BetaSelfHostedWork` object. This is the work resource, which represents a unit of work in a self-hosted environment. In the example 200 response its `type` is `"work"`, and it carries fields such as `id`, `environment_id`, `state`, `stop_requested_at` and `stopped_at`.

Luis changes the function's return type to match `BetaSelfHostedWork` and passes the parsed object back to the caller, so the retailer's tooling can record the work item as the API reported it.